**A CMEK limit for Claude Fable and Claude Mythos models**

A developer who works in a CMEK organization and calls a Claude Fable or Claude Mythos model cannot use structured outputs or strict tool use. This restriction comes from pairing those model families with CMEK. At the platform level both features have general availability on Microsoft Foundry, Google Cloud Vertex AI, Amazon Bedrock, Claude Platform on AWS and the first-party Claude API.